`ca.pem` and the related `docker-compose.yml` edits need attention at every upgrade of self-hosted Claude Managed Agents on Docker Compose. The file holds the certificate of your own certificate authority. The edits are the uncommented mount to `/etc/cma-server/ca.pem`, plus the same mount in the `cma-server` service's own `volumes:` list if it has one. Copy the file and repeat those edits before you start the new stack.